Figures for a single economic indicator, or a comparison of figures across regions, can be brought into Claude through the Oxford Economics MCP connector. The connector's marketplace listing assigns this work, returning numerical economic data and forecasts, to the tool named EconomicData, which is one of the two tools that the plugin includes.